Cowork, the longer-agentic-work part of the Claude desktop app on Linux (beta), depends on QEMU and UEFI firmware packages that vary by architecture:

* x86_64: `qemu-system-x86`, `ovmf`, `virtiofsd`
* arm64: `qemu-system-arm`, `qemu-efi-aarch64`, `virtiofsd`

Ubuntu 22.04 is an exception for `virtiofsd`. That release offers no such package, so the desktop app relies on a copy bundled with it.